Rosa manages support for an event ticketing site. She wants her staff to be able to mark the exact field a buyer should fill in, but she does not want buyers drawing on the page themselves. Her developer asks which switches control this.

Two settings do, in the Zoom plugin's customer support co-browsing guide (`partner-built/zoom-plugin` in the GitHub repository anthropics/knowledge-work-plugins). Annotation means marks drawn on the shared page, and the Zoom Cobrowse SDK takes a separate setting for each side:

```javascript
const settings = {
  allowAgentAnnotation: true,    // Agent can highlight fields
  allowCustomerAnnotation: false // Customer can't annotate
};
```

With `allowAgentAnnotation: true`, the support agent can highlight fields. With `allowCustomerAnnotation: false`, the customer cannot annotate. The guide defines this object on the customer page and passes it as the first argument to `ZoomCobrowseSDK.init`.